Hannah coordinates logistics for a food distributor. She is comparing add-ons for Claude and wants to know whether one of them only lets her look at multi-step jobs and their output, or whether it also includes a way to start one.

In the case of Orion by Gravity, the autonomous AI analyst plugin in the Claude marketplace, the published tools (the named operations it provides) include four for workflows:

```
list_workflows
get_workflow
get_workflow_results
run_workflow
```

Three of the names use the verbs `list` and `get`, with `get_workflow_results` kept apart from `get_workflow`. The fourth, `run_workflow`, is the one Hannah was checking for, because its name refers to running a workflow. She can add the plugin through the Add to Claude link at claude.com/marketplace/plugins/orion.